**Q: Okay, so my agent sees the customer is past due on T-1050. But where does it get the idea that two charges are normal in that situation? This is the customer-support breakout of the Agent SDK workshop.**

That comes from the knowledge base. In Anthropic's agent-sdk-workshop customer-support breakout, the system prompt instruction "Search the knowledge base" leads the agent to the article `kb-duplicate-charges`, which covers this case explicitly:

> "For past-due accounts specifically: the two charges are almost always the catch-up + current. Look at the dates before assuming it's a dupe."

The wording is "almost always," so the article also calls for checking the dates before deciding. On T-1050, the agent combines this guidance with the `past_due` status and explains the two $149 charges instead of refunding one.